Verification of kept-turn thinking after Claude API on-demand compaction (beta `compact-2026-09-04`) has three requirements, all needed at once. Kept turns are the turns that remain in the history behind the `compaction` summary block.

1. The model serving the request can read that thinking.
2. Each compaction request made since the thinking was produced ran on a model with preserved thinking.
3. `system` and `tools` are what the compaction request had.

The third requirement has a single exception: a tool marked `defer_loading: true` that nothing has referenced.